**Unanswered `tool_use` blocks beside a `failed` result**

An unanswered `tool_use` block is a tool call in Claude's last response that has no result yet. When an application ends an async tool call on the Claude API, the message holding the `failed` result also has to answer any such block. A common example is a held wait call, a call to the wait tool that the application hasn't answered, and the recommended answer is `A result arrived.` Server tool calls and MCP connector calls without a result are the exception: they follow the separate rules for requests that include server tools.